**Section 10 clarifications in the December 17, 2024 Anthropic Privacy Policy**

Section 10 (Legal Bases for Processing) of Anthropic's Privacy Policy was reworded, effective December 17, 2024, to clarify potential areas of ambiguity. Anthropic described these as non-substantive clarifications that better described its current practices and did not stem from any changes to its data processing activities. The update also reorganized some sections to make them easier to read, again without changing the substance of any disclosure.